# Self-test: does the reasoning survive this Claude model switch?

Each statement concerns preserved thinking, which decides whether a Claude model can use a thinking block (earlier reasoning) sent back in the history. Decide true or false before reading on.

**"Claude Fable 5.1 reads what Claude Fable 5.2 wrote, since they share a family."**
False. Blocks from Fable 5.2 and Claude Mythos 5.2 have three readers: Fable 5.2, Mythos 5.2, and Claude Opus 5.6. Fable 5.1, Mythos 5.1, Opus 5.5, Sonnet 5.6, Sonnet 5.5, and Haiku 5.5 all miss them.

**"Moving from Claude Opus 5.6 to Claude Mythos 5.2 drops the reasoning."**
True. Nothing except Opus 5.6 reads Opus 5.6's blocks. Claude Sonnet 5.6 is nearly as narrow, with itself and Opus 5.6 as the only readers, so it too loses its reasoning on any Fable or Mythos model.

**"Claude Haiku 5.5 and Claude Sonnet 5.5 read each other."**
False. It works in one direction. Sonnet 5.5's blocks are usable by Fable 5.2, Mythos 5.2, Opus 5.6, Opus 5.5, Sonnet 5.6, and Sonnet 5.5, but not by Haiku 5.5. Haiku 5.5's blocks are usable by those six models and Haiku 5.5. Fable 5.1 and Mythos 5.1 read neither.

**"Claude Mythos 5.2 inherits reasoning from Claude Mythos Preview."**
False. Only Claude Fable 5 and Claude Mythos 5 read Mythos Preview's blocks.

**"Amazon Bedrock and Microsoft Foundry have different model-switch rules."**
False. Model switches behave the same way on every platform.

**"After several switches, only the most recent model matters."**
False. Check every model in the history against the destination. A history with Haiku 5.5 and Sonnet 5.6 turns, sent to Fable 5.2, keeps the Haiku 5.5 reasoning and drops the Sonnet 5.6 reasoning for that request.